**I switched my Claude artifact to "Only you," so everyone I invited by email is locked out now, right?**

That depends on your plan. On Team and Enterprise plans, changing who can open the artifact to "Only you" takes access away from everyone you invited from outside your organization, and their invitations are removed. On Pro, Max, and Ultra plans, the people you invited keep their access after that change, so you'd need to remove them yourself in the artifact's Share menu.

Deleting the artifact is different: everyone you invited loses access. Email invitations to artifacts are in beta on all five of these plans.